Before a legal team can have Claude search its contracts or track its legal requests in Chamelio, an administrator has a step to complete: switching on the MCP feature. The person who does this is the organization's Chamelio admin, and the feature is required for using the Chamelio connector from the Claude marketplace.